**`generate_prompt_with_self_improvement` return values (Python)**

`generate_prompt_with_self_improvement(query, max_attempts=3)` is the Python function that runs the self-correcting loop in the Claude Cookbook guide "Text to SQL with Claude" (published September 23, 2024). It asks Claude for SQL, executes it, and retries with the error message if execution fails. On success it returns the SQL and its result. When every attempt fails it returns `None, None`, so the caller tests the first value before printing anything:

```python
final_sql, result = generate_prompt_with_self_improvement(user_query)

if final_sql:
    print("\nFinal SQL query:")
    print(final_sql)
    print("\nQuery result:")
    display(result)
else:
    print("Failed to generate a valid SQL query.")
```